# Two identifiers and two clocks in a Claude Managed Agents webhook delivery

A webhook delivery from Claude Managed Agents (beta, header `managed-agents-2026-04-01`) has a JSON body that describes an event and three headers: `webhook-id`, `webhook-timestamp` and `webhook-signature`. The body always has this shape:

```json
{
  "type": "event",
  "id": "whe_9d5c1f7e...",
  "created_at": "2026-03-18T14:05:22Z",
  "data": {
    "type": "session.status_idled",
    "id": "sesn_01XYZ...",
    "organization_id": "8a3d2f1e-...",
    "workspace_id": "c7b0e4d9-..."
  }
}
```

**The identifiers.** The top-level `id` names the event, and `data.id` names the resource that changed, here a session. The top-level value is repeated in the `webhook-id` header. It is unique per event and stays the same across delivery attempts. An endpoint can be sent one event several times, so this is the key to deduplicate on: a second arrival of `whe_9d5c1f7e...` is a retry and can be thrown away.

**The clocks.** `created_at` records when the event happened. The Java and PHP SDKs expose it as `createdAt`, and the C# and Go SDKs as `CreatedAt`. The `webhook-timestamp` header records something else: the moment one delivery attempt was signed. Each retry gets a new value.

That regeneration matters for verification. Every SDK except C# offers a helper, `unwrap()` (`Unwrap()` in Go, `verify()` in Rust), that checks the signature and parses the event in a single call. It reports an error when the signature is invalid or the payload is more than 5 minutes old. Because a retry is stamped afresh, this freshness check doesn't reject it.

Across the attempts for one event, then, `webhook-id` is constant while `webhook-timestamp` changes. Store `created_at` when you need the time of the event.